**Our security lead got an email from Anthropic saying our encryption key is failing, and it lists two workspaces. Can I assume those are the only ones affected?**

Don't assume that. When a customer-managed encryption key (CMEK) fails or recovers, Anthropic usually emails the organization members who can manage encryption keys. This is in addition to the `external_key.failed` and `external_key.recovered` events from Claude API organization webhooks (beta). The failure email names workspaces that your key management service (KMS) refused recently, and that list might be incomplete.

For the full set, list your workspaces with `include_default=true` and pick out those whose `external_key_id` is the key's ID. Note the word "usually", too: the email isn't guaranteed to come.